A QA tester is asked whether an edit-stepping plugin for Claude Code has ever been run on real changes, and what its authors saw. He wants reported results to compare against his own trial.

The README of Replay Theater, a mod in the anthropics/claude-code-playground repository, reports two checks made in Claude Code. A rename across three files made 5 edits, and the pane stepped through all of them with its Prev, Next and Close buttons. A Write tool call that created a new file showed as one step. The test runs used Claude Sonnet 5, and the mod was tested on Claude Code 2.1.280.

For a similar trial, he can ask Claude to "rename the function greet to welcome everywhere" and type `/replay` when the turn ends. The MultiEdit path and the fallback to the band above the prompt are untested.